**Go developer here. Where in my agent's `MCPServers` entry does the API token go? I only see `Type`, `Name` and `URL`.**

It doesn't go there. Claude Managed Agents (beta) keeps authentication tokens out of the agent definition, which only declares each Model Context Protocol (MCP) server by name and URL. Credentials come in when you create a session. You store them in a vault, a collection of credentials that you register once and afterwards refer to by ID, and you pass vault IDs at session creation. In the Go SDK that field is `VaultIDs`. Elsewhere it is `vault_ids` (as in Python), `vaultIds` in Java, `vaultIDs` in PHP and `VaultIds` in C#. Each session can therefore authenticate with its own credentials while the agent stays reusable.